**Lab exercise: name-based branching on Claude API errors in two SDKs**

*Background.* Claude API SDK errors support two schemes of classification. One uses the HTTP status code. The other uses the error type string, the API's name for the failure, which all `APIStatusError` subclasses make available.

*Task.* Separate rate limiting (429) from overload (529) without comparing status numbers, first in the Python SDK and then in the Go SDK.

*Python solution.* A single clause is enough:

```python
try:
    msg = client.messages.create(...)
except anthropic.APIStatusError as e:
    if e.type == "rate_limit_error":
        ...
    elif e.type == "overloaded_error":
        ...
```

*Go solution.* Unwrap the error, then switch on the type name:

```go
var apierr *anthropic.Error
if errors.As(err, &apierr) {
    switch apierr.Type() {
    case "rate_limit_error":
        // back off and retry
    case "overloaded_error":
        // handle overload
    }
}
```

*Discussion.*

1. Why does only the Go version have parentheses? Go exposes the string through the method `.Type()`, and Java likewise uses a method, `.errorType()`. Python shares the property `.type` with PHP, Ruby and TypeScript.
2. Could the Go version have used numbers? Yes. Once `errors.As` has filled in `apierr`, a switch on `apierr.StatusCode` is equally available.
3. What belongs in the rate-limit branch? An `*anthropic.Error` whose `StatusCode` is 429 calls for backing off and then repeating the request. The exception is a 429 triggered by a monthly spend cap, which is not retryable.
4. What do both solutions omit? Neither handles a network failure. Python needs an `except anthropic.APIConnectionError` clause, and Go needs an `else` after the `errors.As` check.